Priya maintains a recipe app for iPhone whose chat screen already talks to Apple's on-device model. She wants Claude to answer instead, and she dreads rewriting her streaming and tool code around a second client.

Claude for Foundation Models, the Swift package `ClaudeForFoundationModels`, fits her case. It lets an app use Claude as a server-side language model through Apple's Foundation Models framework. The package conforms Claude to the framework's `LanguageModel` protocol, so Priya keeps the `LanguageModelSession` API she already uses. `respond(to:)`, streaming, guided generation and tool calling all work the same way as with the on-device model.

```swift
let model = ClaudeLanguageModel(name: .sonnet5, auth: .appAttest(clientID: "clid_..."))
let session = LanguageModelSession(model: model)
```

The client ID comes from registering the app in the Anthropic console. The package is in beta, targets the OS 27 betas, and its APIs may change before general availability.